Alice has just clicked "Connect Slack" in a sales follow-up tool, and the PHP backend now has her OAuth tokens. The developer needs the tool's agent to use them when it talks to Slack's MCP server. In Claude Managed Agents (beta), those tokens become a credential inside a vault, the store that sessions attach for MCP server auth. The PHP SDK call is `$client->beta->vaults->credentials->create`. Its `auth` array has the type `mcp_oauth`, the server URL that the credential is for, the access token, an expiry timestamp and a `refresh` block:

```php
$credential = $client->beta->vaults->credentials->create(
    vaultID: $vault->id,
    displayName: "Alice's Slack",
    auth: [
        'type' => 'mcp_oauth',
        'mcp_server_url' => 'https://mcp.slack.com/mcp',
        'access_token' => 'xoxp-...',
        'expires_at' => '2026-04-15T00:00:00Z',
        'refresh' => [
            'token_endpoint' => 'https://slack.com/api/oauth.v2.access',
            'client_id' => '1234567890.0987654321',
            'scope' => 'channels:read chat:write',
            'refresh_token' => 'xoxe-1-...',
            'token_endpoint_auth' => [
                'type' => 'client_secret_post',
                'client_secret' => 'abc123...',
            ],
        ],
    ],
);
```

`$vault` is a vault created beforehand with `$client->beta->vaults->create`.